To help a researcher find a niche and steer the search for ideas, it can be useful to learn which kind of scientific advance appeals to them. Anthropic's Bio-Research plugin offers a map for this purpose, crossing two dimensions, Logic and Technology, with three categories of work: Perturbation, Measurement, and Theory/Computation. The categories are called the three pillars of scientific work, and they appear in the Intuition Pumps reference of the plugin's scientific-problem-selection skill.